While reviewing a pull request for a Windows classroom app, a senior engineer notices that the same subscribe routine runs both when a lecturer starts showing slides and when she resumes after a pause. He asks what stops the app from subscribing to one stream twice.

The Canvas API example in the Zoom plugin's Windows guide to the Zoom Video SDK prevents duplicates by tracking active shares in a map keyed by share action, the object that represents one specific share stream. It skips any share action already in the map and adds one only after a successful subscription.

```cpp
std::map<IZoomVideoSDKShareAction*, bool> activeShares_;

// Before subscribing
if (activeShares_.find(pShareAction) != activeShares_.end()) {
    return;
}

// After subscribeWithView returns ret
if (ret == ZoomVideoSDKErrors_Success) {
    activeShares_[pShareAction] = true;
}
```

Since a subscription remains active during a pause, a share that was subscribed at Start is skipped at Resume.